**Three views of an accepted redline: Word, pandoc and accept_changes.py**

A redline is a Word document whose edits are recorded as tracked changes. Anthropic's docx skill compares how three tools accept one particular change, the deletion of a whole paragraph.

Because a `.docx` is a ZIP archive of XML files and docx-js (the `docx` npm package the skill uses for new documents) cannot open existing files, the skill makes such edits in `word/document.xml` and re-zips. A full paragraph deletion there consists of a `<w:del>` around each run plus a deleted paragraph mark, with `<w:del/>` placed first among the `rPr` children as the schema demands:

```xml
<w:pPr><w:rPr><w:del w:id=".." w:author=".." w:date=".."/></w:rPr></w:pPr>
```

Accepting that mark should join the paragraph to the one below, so a paragraph with all runs deleted vanishes.

| Tool | Joins the paragraphs? |
|---|---|
| Word | Yes |
| `pandoc --track-changes=accept` | Never |
| `python scripts/accept_changes.py in.docx out.docx` (LibreOffice) | Yes, except when an empty spacer paragraph follows the deleted one |

pandoc is also the skill's reading tool (`pandoc -t markdown file.docx`), while `accept_changes.py` produces a clean copy with every change accepted. When either fails to join, the text is stripped and the emptied paragraph stays, showing as a stray empty bullet if it was auto-numbered. The skill calls this an artifact of the view and directs Claude to check paragraph deletions in the XML.

The accepted view has a second blind spot, since edits made without tracking are invisible in it. `python scripts/office/validate.py out.docx --original doc.docx` runs XSD checks (`--auto-repair` fixes common issues), and adding `--author "<the name you redlined under>"`, which needs `--original`, lists any text changed outside `<w:ins>` or `<w:del>`.